**Q: Claude direct from Anthropic or through our cloud provider. Does the CISO webinar compare them?**

Yes. Choosing a deployment model is one of the listed topics of Anthropic's on-demand webinar "Enterprise Readiness: A CISO's Guide to Deploying Claude." The two models under comparison are using Claude directly from Anthropic and using Claude through your cloud provider.

The webinar covers the trade-offs between them and looks at how each choice affects three areas. One is data handling, another is identity, and the third is which controls your organization owns. Dor Fledel and Belinda Neal of Anthropic present the material as part of a walkthrough of a successful enterprise rollout.